A marketing analyst named Tomás has a Claude Code plugin called `brand-voice` that reaches his machine by syncing from claude.ai. This week he is writing SQL rather than copy, so he wants it off until Monday. He isn't sure what to call it on the command line, since the usual `name@marketplace` form points at a marketplace.

Plugins synced from claude.ai have their own identifier for the Claude Code shell commands `claude plugin disable` and `claude plugin enable`: the plugin name followed by `@synced`. Tomás passes `<name>@synced` as the plugin argument in both directions:

```bash
claude plugin disable brand-voice@synced
claude plugin enable brand-voice@synced
```

The first line turns the plugin off without uninstalling it, and the second turns it on again. One exception applies: if his organization requires that synced plugin, the disable command fails and saves nothing.